Two different problems with a client tool get the same signal on the Claude API. In one, the call was fine but the tool that your code ran threw an error, such as a network failure. In the other, Claude's call was invalid from the start. A third problem, an error inside a server tool like web search, calls for no signal from you, because the API returns that error in the tool's own result block. For the first two, send a `tool_result` block and set `is_error` to `true`.